`allium-investigation` is a component of the Allium plugin for Claude, which queries blockchain data. It investigates a question about an onchain entity, a protocol, a market or a wallet using Allium. Its description in the Claude marketplace sets the condition for use: the task should need "a defensible analytical answer rather than a one-off lookup."